Before installing the sandboxes for self-hosted Claude Managed Agents on Google Kubernetes Engine (GKE), look up your cluster's API endpoint, replacing `my-cluster` with its name:

```bash
gcloud container clusters describe my-cluster --format 'value(endpoint)'
```

The address matters because it is usually public, and the documented install lets sandboxes out to the public internet, which would put the endpoint within their reach. You close that path by entering the address under `egress.clusterCIDRs` in the sandboxes' values file.